**Q: I heard that zero data retention means nothing at all is kept when you use Claude's strict tools. True?**

Not entirely. Strict tool use on the Claude API, which you enable with `strict: true` on a tool, has qualified eligibility for zero data retention (ZDR). Your prompts are not stored, and neither are Claude's outputs. One item is cached: the JSON schema, which is kept for up to 24 hours since it was last used. The period is measured from the most recent use of the schema, not from the first request that sent it.

Restrictions also apply to Covered Models, so check whether the model you call falls in that category before you rely on these terms.